**When a Claude Code loop ends because the work is done**

A loop such as `/loop check the deploy` doesn't always need you to stop it. Because no interval was given, it runs in self-paced mode, and in that mode Claude can finish the loop on its own when the task is complete. The pending wakeup disappears right away. Claude Code's mechanism for this is a call to the `ScheduleWakeup` tool with `stop: true`.